**Zoom webinar surveys and templates: which scopes?**

Per the granular OAuth scopes reference in the Zoom plugin (Anthropic's knowledge-work-plugins repository), "Get a webinar survey" uses `webinar:read:survey` and "Delete a webinar survey" uses `webinar:delete:survey`. On the template side, "Create a webinar template" uses `webinar:write:template` and "List webinar templates" uses `webinar:read:list_templates`. All four endpoints are listed with the base scope plus `:admin` and `:master` variants, so listing templates, for example, appears as `webinar:read:list_templates`, `webinar:read:list_templates:admin` and `webinar:read:list_templates:master`.